**`sshHostAllowlist` for Claude Desktop SSH sessions**

`sshHostAllowlist` is a key in the Claude desktop app's third-party inference configuration, the configuration from which the app reads its LLM gateway routing. An LLM gateway is an organization's proxy between Claude Code and the model provider. The key lists the hosts allowed for SSH sessions. With a gateway configuration, SSH sessions are off by default, and listing hosts in this key turns them on. Either you or your administrator can add the list. These sessions require Claude Desktop v1.40609.0 or later.